**Q: I set my own `Authorization` header on a remote MCP server. The token got rejected and Claude Code just says the connection failed. Shouldn't it fall back to OAuth?**

It doesn't. When a remote Model Context Protocol (MCP) server rejects your configured `Authorization` header while Claude Code is connecting, you get a failed connection with no OAuth fallback. Try these fixes in your `headers` or `headersHelper` configuration:

- Check that the token is valid for the MCP endpoint.
- If the header comes from a `${VAR}` environment variable reference, check whether Claude Code reads that variable as empty. In a remote server's `headers`, credential variables such as `ANTHROPIC_AUTH_TOKEN` read as empty, so `Bearer ${ANTHROPIC_AUTH_TOKEN}` sends `Bearer ` with no credential.
- Remove the header to use the OAuth flow.